Artifacts in Claude, a category that includes work made with Claude Design, Claude Slides, and Claude Docs, count toward a plan's usage limits in the same way as the rest of a user's work with Claude. Larger requests, such as a full deck or design, use more of the limit than a typical message does. Anthropic directs users to its Help Center for current details.